`request_body_encoding_invalid`, `request_body_encoding_unsupported` and `request_json_values_limit_exceeded` are request-body error codes that the Claude API's token counting endpoint, `POST /v1/messages/count_tokens`, returns with HTTP status 400. A fourth code in the same family, `request_body_too_large_after_decoding`, arrives with HTTP status 413. All four are values of `error.details.error_code` in the response body.